**Q: I assumed the system prompt only decides whether a Managed Agents run starts, and the run's internals are out of my hands. True?**

No. With dynamic workflows in Claude Managed Agents (beta), the agent writes the workflow from what its system prompt says, so prompt lines also shape how a run does the work. Four common ones:

- **Reviews:** have a second agent review every item when a miss is costly. This adds about one more agent per item.
- **Failures:** "One agent failing must not fail the run."
- **Date and time:** "Take the current time inside the workflow and give the date and time to every agent." A run's agents don't know them otherwise.
- **Time limit:** "Give the run a one-hour time limit."

Add a line when the job calls for it, worded for your agent's domain.